**Checking before I set things up: Anthropic's design plugin has no analytics server included, correct?**

Correct. Product analytics is the only one of the six connector categories in the design plugin of Anthropic's knowledge-work-plugins repository that has no included MCP server. Chat, design tool, knowledge base, project tracker and user feedback each include at least one. The category still has a placeholder, `~~product analytics`, which plugin files use for whatever analytics tool the user connects. Amplitude, Mixpanel, Heap and FullStory are listed as options, and any MCP server in that category works.